**How to run the first checks for a card-decline spike (oncall-kit example)**

The fictional card-declines triage reference in Anthropic's anthropics/oncall-kit repository prescribes four checks for its made-up web shop. A decline is a card payment that does not go through, and the checks narrow down why declines are rising. Run them in this order.

**Step 1: Establish scope.** In `metrics`, split the decline rate by processor, by card network and by region, and ask whether one slice moved or all of them did. As a rough guide, a spike confined to one processor suggests an upstream problem, and a spike in every slice suggests the shop's own systems.

**Step 2: Look upstream before looking at deploys.** Open the payment processor's status feed first. An incident can begin at the same time as a deploy by coincidence, and two past incidents in the example were misattributed that way. This step was moved ahead of deploy correlation after a failed replay, in a note dated 2026-06-02.

**Step 3: Build the timeline.** Compare the onset of declines with the `deploys` window in #releases and with any risk-rule changes. In the example's history, risk-rule pushes do not post to #releases, so a quiet releases channel does not show that the rules are unchanged. Check the rules changelog explicitly.

**Step 4: Read the declines themselves.** From `logs`, sample 20 decline reasons and sort them. Issuer declines, gateway errors and the shop's own risk rejections are three different incidents, even though each can sit behind a rising decline rate. The reference titles this step "Read declines honestly."